**How to cite a local PDF with the Claude Messages API in Python**

A PDF on disk can be sent inside the request as base64 data. With citations enabled, Claude's answer carries references to the pages that support it.

1. Read the file's bytes, encode them with `base64.standard_b64encode`, and call `.decode()` to get a string.
2. Put that string in the `data` field of a `base64` source whose `media_type` is `application/pdf`.
3. Enable citations on the `document` block, and place a `text` block with your question after it.

```python
import base64
import pathlib
import anthropic

client = anthropic.Anthropic()

pdf_base64 = base64.standard_b64encode(
    pathlib.Path("/path/to/document.pdf").read_bytes()
).decode()

response = client.messages.create(
    model="claude-opus-5-6",
    max_tokens=1024,
    messages=[{
        "role": "user",
        "content": [
            {
                "type": "document",
                "source": {
                    "type": "base64",
                    "media_type": "application/pdf",
                    "data": pdf_base64,
                },
                "citations": {"enabled": True},
            },
            {"type": "text", "text": "Summarize this document."},
        ],
    }],
)
print(response)
```

The API pulls the text out of the PDF and divides it into sentences. This is why the PDF type works best for files with text content.

Citations of the file come back with type `page_location`. Each one has `cited_text`, `document_index`, `document_title`, `start_page_number`, and `end_page_number`. The start page counts from 1 and the end page is exclusive, so a start of 1 with an end of 2 covers page 1 alone. The `cited_text` value is the exact quoted passage, and it adds nothing to your output token count.